**How to build the short reply for a morning report in Claude for Manufacturing**

The Claude for Manufacturing plugin treats three outputs as reports that are read on a page rather than in chat: the morning report, the Operations page and the supplier bid comparison. Its shared reply rules, in `shared/replies.md`, tell a skill to proceed as follows when the whole report is requested.

**Step 1: confirm that the page exists.** A short reply is allowed only if this run wrote the full page somewhere the person can open, meaning a publish returned its URL or the page was saved as an HTML file that the reply names. With no file writer and no publish, the page is printed in the reply in full.

**Step 2: write six items, in order, each one sentence.**

1. Safety, one line per item: a safety-flagged record, a record under *"Blocked — safety status unknown"*, or *"Safety status: not assessed"*. Lockout lines come first and in full.
2. Site, production day and freshness state (data complete, or the gap), on one line.
3. The headline: good output against plan, plus OEE (overall equipment effectiveness) or why it is not computed.
4. At most three exceptions, a line each.
5. Decisions waiting today, or *"No decisions waiting today."*
6. The URL or file path of the full page.

**Step 3: strip the detail.** Tables, logs and methods stay on the page. An exception or a decision is stated as the thing and its number, and the explanation is left on the page. Each number must be one that the page prints.

**Step 4: count before sending.** The target is about 150 words and 200 is a hard limit. Lockout lines are exempt from the count.